**Do I need someone to create a Claude Console user for me before I can log in for Claude Platform on AWS?**

No. Claude Console access for Claude Platform on AWS is federated through AWS IAM, and your Console user is provisioned just-in-time when you first sign in. What you need is an IAM role with the right permission:

1. Assume an IAM role that has `aws-external-anthropic:AssumeConsole`.
2. In the AWS Console, open the Claude Platform on AWS page.
3. Pick one of the two Claude Console roles, **Admin** or **Developer**, and click **Sign in**.

At that point the AWS Console issues a JWT and sends your browser to `platform.claude.com`. If you're waiting on a colleague for anything, it is the IAM role with that permission.